**Filling in a deployment manifest for a Go app that uses SPIFFE with Claude. Which environment variables feed `FederationOptions`?**

Anthropic's SPIFFE sample for the Go SDK fills four fields of `option.FederationOptions`, from the package `github.com/anthropics/anthropic-sdk-go/v2/option`, and reads each from one variable:

```go
option.FederationOptions{
	FederationRuleID: os.Getenv("ANTHROPIC_FEDERATION_RULE_ID"),
	OrganizationID:   os.Getenv("ANTHROPIC_ORGANIZATION_ID"),
	ServiceAccountID: os.Getenv("ANTHROPIC_SERVICE_ACCOUNT_ID"),
	WorkspaceID:      os.Getenv("ANTHROPIC_WORKSPACE_ID"),
}
```

Put those four variables in the manifest. The rule ID is the `fdrl_...` value of the federation rule that matches your workload's SPIFFE ID. The struct is the second argument to `option.WithFederationTokenProvider`, and the first is your function that fetches a JWT-SVID (SPIFFE's signed JWT) from the SPIFFE Workload API.